**Which credentials sign a Claude request once user profiles are added?**

Your cloud platform's credentials still do. Adopting user profiles, which tie requests to end customers, doesn't change how requests to Claude authenticate on Microsoft Foundry, Amazon Bedrock or Claude Models on Google Cloud (Google managed). The new credentials that appear in the setup serve profile management only. They belong to the Anthropic organization where you create the user profiles, which for these three platforms sits on another platform and is usually an organization on the Claude API.